**Q: With linked billing, do requests run inside the customer's Claude Console organization? I figured each customer would bring their own rate limits and settings along with their payment.**

No. Under linked billing (beta), requests run in your platform's organization, and only the billing goes to the customer. Settings in the customer's organization, such as IP allowlists, encryption keys, and data retention, don't apply to those requests. Content is handled under your organization's agreement with Anthropic.

Capacity works the same way: all of your linked customers share your organization's rate limits, model access, and service tier.

For this reason, customers who need HIPAA, FERPA, or CMEK coverage shouldn't be linked during the beta.